# Comparing the Five Breakout Room Roles in the Zoom Windows Meeting SDK

The Zoom Windows Meeting SDK splits breakout room functionality into five roles. Every role has a separate C++ interface, and a single user may hold more than one role at the same time. The table follows the breakout rooms guide in the partner-built Zoom plugin for Claude.

| Role | Interface | What it can do |
|---|---|---|
| Data | `IBOData` | Read breakout room info, user assignments and names |
| Admin | `IBOAdmin` | Manage running rooms, receive help requests, assign users, broadcast |
| Creator | `IBOCreator` | Create and modify rooms, configure settings, preassign users |
| Assistant | `IBOAssistant` | Join any room without assignment (minor role) |
| Attendee | `IBOAttendee` | Join the assigned room, request help from the admin |

**Creator and Admin.** Both roles deal with placing users, in different terms: `IBOCreator` preassigns them, while `IBOAdmin` assigns them. The Creator builds and changes the rooms and sets their configuration. The Admin manages rooms that are running, and it is also the role that broadcasts.

**Attendee and Assistant.** Both roles join rooms, under different conditions. An Attendee joins the room to which it was assigned. An Assistant needs no assignment and can join any breakout room, although the guide labels it a minor role.

**Attendee and Admin.** These two sit at opposite ends of a help request. The Attendee asks the admin for help, and the Admin receives the request.

**Data.** The capabilities listed for `IBOData` are all reading: room information, which users are assigned where, and names.